Verification access, the access that you grant Anthropic in your cloud when you link an account in the Verification Portal, can be removed at any time. The instructions are on the account's page in the portal, under **How to revoke**. Removing the access leaves the account linked. There is one consequence for an AWS account or a Google Cloud project: you can't refresh the linked account until you grant the access again.